**Q: I assumed one Disconnect button would remove everything between Claude and Slack. Which one do I press?**

That depends on what you want removed, because the Claude app in Slack and the Slack connector are disconnected separately.

* **Claude app in Slack:** open the app's **Home** tab in Slack and select **Disconnect**. This disconnects your Claude account from the app.
* **Slack connector** (the Team and Enterprise feature that lets Claude in claude.ai search Slack): go to **Customize > Connectors** in claude.ai, find **Slack**, and select **Disconnect**.

To remove both, do both. Before you proceed, note that disconnecting removes your account connection and deletes past conversations within 30 days.